`StorefrontBackend` and `MerchantBackend` are the classes that the `/review-commerce-agent` command of the commerce-builder Claude Code plugin has an existing agent subclass. The command compares a shopping or merchant agent with the anthropics/commerce-agents reference in a conversion table and converts the rows the user picks. Before the first code row is converted, the agent's existing service calls become a subclass of one of these two classes. The command gives the reason directly: "that lets the rows land one at a time."